**Code review dispute: a teammate flagged my `service_tier: :auto` as invalid for the Claude Ruby client and wants the constant. Who's right?**

Your version is valid, though the constant has a real benefit. Enum parameters in the Anthropic Ruby SDK have a "relaxed" type, meaning they take either an enum constant or its literal value. Constants preserve the tagged type information that the SDK attaches to its enum symbols.

```ruby
anthropic = Anthropic::Client.new

# Constants
anthropic.messages.create(
  max_tokens: 1024,
  messages: [{role: "user", content: "Hi"}],
  model: Anthropic::Model::CLAUDE_OPUS_5_6,
  service_tier: Anthropic::MessageCreateParams::ServiceTier::AUTO
)

# Literals
anthropic.messages.create(
  max_tokens: 1024,
  messages: [{role: "user", content: "Hi"}],
  model: :"claude-opus-5-6",
  service_tier: :auto
)
```

Both calls are permitted, and the same choice applies to `model`.